**Q: Where was tool name validation supposed to happen under the MCP naming proposal: when a tool gets called, or earlier?**

Earlier, at registration time. SEP-986, the Model Context Protocol (MCP) proposal on tool name format created on 2025-07-16, suggests that a reference implementation can be provided by updating the MCP core library to enforce the name validation rules when a tool is registered. It adds that existing tools can be updated to provide aliases for their new conforming names, with warnings for deprecated formats, and that example code and migration scripts can be included in the MCP repository. This is phrased as what can be done, not as a report that it shipped. For current requirements, rely on the MCP specification and its changelog.